Hackathons are one form of experiential learning that Anthropic's Enterprise AI Transformation Guide for Retail recommends, with the advice "Don't overlook the power of experiential learning." According to the guide, hackathons inject energy into what could otherwise feel like mandatory training. Its reasoning is that learning happens organically when teams compete to solve real business problems using AI.